# Moving a personal Claude account into a Team or Enterprise organization

A personal account is the Claude account that a person signed up for on their own, on the Free, Pro, Max, or Ultra plan. An organization account is the one that comes with an organization's Team or Enterprise plan. One email address can hold both, and clicking your initials or name in the lower left corner switches between them.

When the two accounts share an email address, much of the work in the personal account may be able to move into the organization's workspace. Some of it can't move. There are two paths:

| Path | Who starts it | Plans |
|---|---|---|
| Voluntary migration | The account holder | Team and Enterprise |
| Claiming accounts on the organization's domain | An admin | Enterprise only |

The path doesn't affect the content, since both move the same things for each person. Individual chats can't be selected. The last screen before confirmation lists what will and won't move from that particular account, and nothing changes until the person clicks "Move now." A move can't be reversed.

No immediate decision is required unless an admin has claimed the account. Choosing **Keep both accounts** leaves the personal account active with nothing changed, and the move can be started later from Settings > Account.

Two Enterprise settings rule out bringing data at all. An Enterprise organization that has turned on HIPAA readiness or customer-managed encryption keys (CMEK) can't receive data from a personal account, whether the user or the admin starts the move. A person in that position can export their data first to have a copy, although the export leaves out the original files they uploaded.